A team lead whose developers rely on an AI engineer sees that a new Claude model has been released and wonders how long it takes to reach the tool they use. For Devin, the AI software engineer made by Cognition, co-founder and CPO Walden Yan answered this in a Q&A with Anthropic. Cognition tries to implement a new Claude model as soon as it has access. The fastest path carries a condition, in Yan's words: "If we're confident the model is strictly better than what we have out there, we'll usually straight swap out on day one." A day-one swap is therefore the usual practice when Cognition is confident the new model beats what is in production, rather than a guarantee for every release.